Sending `anthropic-workspace-id` unconditionally is a mistake to avoid when calling the Claude API over raw HTTP with an organization-wide key. The header supplies a workspace ID (`wrkspc_...`), and a key scoped to the whole organization does require it on requests such as those to `/v1/messages`. Admin API requests behave in the opposite way and refuse it. A client holding such a key therefore has to decide per request: omit the header for the Admin API and include it elsewhere.